**Editing `messages` during an async-to-ordinary conversion**

The conversion of an async call into an ordinary call, a fix for some Claude Messages API errors, runs in sequence:

1. If the call is running, wait for its final result or end it yourself.
2. Swap its first result for one final result holding the output Claude should keep, with no text saying the call is running.
3. Delete its late results and any `user` message that becomes empty.
4. Add a `user` message if `messages` now finish on a response from Claude.